**Test fixtures pass, live traffic never matches `scan_invalid_archive`**

*Python client for the Claude Plugins API. The branch for refused archives works in unit tests but never fires live, though I know some scans errored that way. We send the `ce-plugins-2026-09-01` beta.*

That beta is the cause. A request that sends `ce-plugins-2026-09-01` gets the `reason` values of an `errored` content scan with hyphens where the underscores would be, so your live responses say `scan-invalid-archive`. The same swap produces `scan-did-not-finish` and `scan-unavailable`. Either rewrite the fixtures and comparisons with hyphens, or normalize before matching:

```python
reason = scan["reason"]  # scan is the content_scan object
if reason is not None:
    reason = reason.replace("-", "_")
```

Keep the `None` check, because `reason` is `null` when a compliance configuration prevented the scan.